**The confirmation summary in tres-invoice-bill-matching**

The confirmation summary is a table that the `tres-invoice-bill-matching` skill, in the TRES Finance plugin for Claude Code, has Claude show before applying any changes. Its rows are Transaction, Invoice/Bill, Payment account, Align fiat, and Sync to ERP after match. Only human-readable values appear: the truncated tx hash (such as `0xabcd…1234`), the deposit account's name, and the invoice or bill number or the customer or vendor name. Internal IDs, namely `subTxId`, `depositAccountId` and the database `entityId`, are kept for the mutation payload. They stay hidden from the user in the summary and when results are reported.